**`CallToolResult::error` in a Rust MCP server**

`CallToolResult::error` builds a tool result that the Model Context Protocol (MCP) client receives as a tool failure. It takes a vector of content blocks, such as `ContentBlock::text("...")` with a message. In the `rmcp`-based Rust weather server from the MCP tutorial (revision 2026-07-28), tools return it wrapped in `Ok(...)` whenever a request to the upstream weather service fails. `make_nws_request` is the server's own HTTP helper for calling that service:

```rust
let Ok(forecast_data) = make_nws_request::<ForecastResponse>(&forecast_url).await else {
    return Ok(CallToolResult::error(vec![ContentBlock::text(
        "Unable to fetch detailed forecast.",
    )]));
};
```